"Give me the commands, in order," says the maintainer of an aquarium-supply shop's chatbot, who has the admin role and wants to make organization-wide changes from her laptop this afternoon.

She needs an `org:admin` access token for the Claude Platform Admin API. With the latest version of the `ant` CLI installed, she runs this in a shell kept for administration:

```bash
ant profile list
unset ANTHROPIC_API_KEY
ant auth login --profile admin --admin
export ANTHROPIC_AUTH_TOKEN=$(ant auth print-credentials \
  --profile admin --access-token)
```

The first line shows her profiles, with an asterisk on the active one, which she notes for switching back. The second stops the SDK and CLI from using the key instead of the token. The last two sign in and export the token.

The login also makes `admin` the active profile in her other shells. Until she switches back, clients there that use the active profile can run as an admin.